The Trainium2-powered version of Claude 3.5 Haiku, a faster variant of the model running on AWS's Trainium2 AI chip, launched in preview in Amazon Bedrock on December 3, 2024. At launch, Anthropic said it was available in the US East (Ohio) Region via cross-region inference. Its price was $1 per million input tokens and $5 per million output tokens.